Activity Feed events in Anthropic's Compliance API state who acted, what they did, and when. Authentication, chat creation, file uploads, project changes, administrative actions, and similar resource events are recorded. The feed can therefore show that a chat was created, but it holds neither the prompt text nor the model responses inside chats or messages. Its coverage extends beyond Claude Enterprise: Claude Console workloads, and Claude API workloads authenticated with an API key, expose their administrative and resource events through the Activity Feed.